**My import failed after I signed in to claude.ai and fetched the export. Should I close the wizard and start fresh?**

Check the wizard before you close it. In Claude Desktop on third-party (3P), an export that you fetched by signing in is deleted as soon as the import wizard closes, and you can fetch an export only so often, because a limit applies. If the **Import** button is still on screen after the failure, leave the wizard open and click **Import** a second time. In every other situation, such as when the button is no longer shown or you imported from a file, start the import again from **Settings > Import & export**.